**Needs vault** is a label that the card for a tunneled MCP server can show in place of **Connect**, in the Create session dialog box of the Claude Console. When you see it and the server requires OAuth or a bearer token, go to **Credential vaults** and add a vault holding a credential for the URL on the card's **Resolves to** line. A server that requires no authentication needs no action, whichever of the two the card displays. This applies to Claude Managed Agents sessions that use MCP tunnels, which are in research preview on Claude Platform.